# How to Record a Buyer's Sourcing Decision with `supplier-quote-request`

These steps describe the fields that capture who decided, when and why in the selection record of Anthropic's claude-for-manufacturing plugin. The selection record is the entry defined in the plugin's supplier-bid contract that notes which supplier bid a buyer chose.

1. **Wait for the decision.** The record is written only after the bid comparison has been on screen and the buyer has said which bid they chose. One record is written per decision, under the *Supplier send and selection* gate in `approval-gates.md`.

2. **Get the decider's name.** `decided_by` is required and takes the name exactly as the buyer gave it. When no name has been offered, the `supplier-quote-request` skill asks for one instead of leaving the field blank.

3. **Stamp the time.** `decided_at` is a required timestamp with time zone that marks when the buyer stated the decision in the conversation. If the buyer names a date that the session clock disagrees with, use the buyer's date and mark the time as not known.

4. **Copy the reason, if there is one.** `buyer_reason` is optional, a string or null. It holds the buyer's words verbatim and is never written for them, so a buyer who gives no reason leaves it null.

5. **List what was on screen and who was missing.** Put every bid shown at decision time in `compared_bid_refs`. Put suppliers that had no bid at that time in `not_responded`, which is an empty list when all of them responded. Both lists are required.

The contract's sample record, with made-up data, fills several of these fields as follows:

```yaml
buyer_reason: "Approved source, no tooling, fits the Example Hydraulics date."
decided_by: "Dana Whitfield"
decided_at: 2026-10-27T10:05:00-04:00
not_responded: []
```